**Why some threads are missing in the terminal**

While following a multiagent Claude Managed Agents session in a terminal, you can read the messages that the session's own agent exchanges with the agents it delegates to, because those are part of the primary thread. The other threads are not followed there. Full coverage comes from the browser viewer, which the `--web` flag of `ant beta:sessions connect` opens (`ant` CLI 1.32.0 or later):

```bash
ant beta:sessions connect sesn_011CZkZAtmR3yMPDzynEDxu7 --web
```